**Q: I keep seeing people mention "auto mode" for Claude Code. What is it, and when did it show up?**

Auto mode is a permissions mode in Claude Code that Anthropic introduced on March 24, 2026. A permissions mode governs how Claude Code gets approval for actions such as writing files or running bash commands. In auto mode, Claude makes those permission decisions on your behalf, so you are asked less often. It doesn't act unchecked, though: safeguards monitor actions before they run. The two parts go together in Anthropic's description of the feature, with Claude deciding and safeguards watching each action ahead of execution.